A network engineer named Farid is writing firewall rules for a VM that Claude Code runners will connect through. He asks which port the runners dial and where he can check whether the service is ready.

For Claude Code's self-hosted Agent Proxy (public beta), two lines in the systemd unit `agent-proxy.service` answer him:

```ini
Environment=SELF_HOSTED_AGENT_PROXY_LISTEN_ADDR=:8443
Environment=SELF_HOSTED_AGENT_PROXY_HEALTH_ADDR=127.0.0.1:8081
```

The listener, which runners connect to, uses port 8443. It should take connections only from the runners' network or from a TLS terminator in front of it. The health endpoint sits on `127.0.0.1:8081`, so Farid checks it on the VM itself:

```bash
curl http://127.0.0.1:8081/readyz
```

After the unit starts, this answers 200 within about 30 seconds. If his team's port or file paths differ from these values, he changes them in the unit.